**MEMORY.md index limits in Claude Code**

MEMORY.md is the memory index in Claude Code, and it has a read limit. Two releases in July 2026 changed how that limit was handled. In 2.1.210 (July 14, 2026), a memory write that left the index over its read limit produced an explicit error in place of silent truncation. In 2.1.211 (July 15, 2026), the over-limit warning began measuring only loaded content, leaving out frontmatter and HTML comments.